**Preparing a PDF on disk for upload (Rust)**

*New to the Anthropic Rust SDK here. I have `report.pdf` sitting on disk. How do I turn it into something the Files API will accept, and how do I say it's a PDF?*

Build an `anthropic::Upload`, the value that describes the file you're going to send. `Upload::from_path` creates one from a path. It is async, so you await it, and then you chain `content_type()` to set the MIME type:

```rust
use anthropic::Upload;

let upload = Upload::from_path("report.pdf").await?.content_type("application/pdf");
```

Watch the order: `.await?` comes straight after `from_path`, and `content_type("application/pdf")` is called on the resulting `Upload`. That value is what you then pass to `client.files().upload(upload)` to send the file to the Files API.